A Claude Code status line script that needs the terminal's size cannot rely on querying the terminal itself. The script has no connection to the terminal, so a direct call like `stty size` can fail. Claude Code supplies the dimensions instead, refreshed on every run of the script. Read the height from the `LINES` environment variable and the width from `COLUMNS`, as this Bash line does:

```bash
echo "${COLUMNS} columns wide, ${LINES} lines high"
```